**Q: Since Claude is already in my terminal for `/cwc-setup`, I figure it'll also draft my Agent Battle system prompt and kick off the first run. That's part of setup, isn't it?**

It isn't. The `/cwc-setup` Claude Code command in anthropics/cwc-workshops limits Claude to setup only. Its instructions tell Claude not to edit `my_agent.py`, the file that holds your agent's configuration, and not to suggest what to put in `AGENT["system"]`, because writing that is the workshop itself. Claude is also told not to run `python3 my_agent.py` for you and to hand off once setup reaches `▸ ready`.

A fourth rule concerns your credentials: the command tells Claude never to echo the value of your `ANTHROPIC_API_KEY` into the chat.